**Building and analyzing forms without leaving Claude**

Someone who needs a survey, a research questionnaire, a client intake form or an internal request workflow can handle it from a Claude conversation. Creating the form, updating it, reviewing submissions and analyzing responses can all be done in natural language, "all without leaving Claude," as the marketplace listing puts it. The plugin that offers this is the Jotform connector, found in the Claude marketplace.